A developer adapting an advisor workflow for her firm wonders how the helper that fetches tax data knows which year to fetch, and what happens when an advisor asks about an earlier one.

In Anthropic's Claude for Financial Advisors plugin, the estate-and-tax-brief skill hands its reads to extractor subagents named `claude-for-financial-advisors:source-extract`. The tax look-back read in Step 3 is time-bounded, so the dispatch tells the extractor the window as well as the schema, the set of fields to fill. The default window is the household's most recent filed tax year, and that same year is used for the tax constants, such as the federal and state bracket tables. If the advisor named a year, the skill tells Claude to hand the extractor that year instead.